To see the sample shop from Anthropic's claude-cookbooks repository in a browser, a developer serves its single page on 127.0.0.1, where the demo data is identical on every run. The signed-in person is named in the `X-User` header, and the page's calls to the API are made as JSON. The module that serves the page is `tinyshop.web`, part of tinyshop:

```
python -m tinyshop.web --port 8000
```